**I wired up a webhook alert for when a Managed Agents session terminates. That covers monitoring, doesn't it?**

It covers one of three recommended triggers. For Claude Managed Agents (beta), set up webhook alerts for each of these moments in a session:

- It goes idle.
- It reaches its budget, the spending cap set with `budget`.
- It terminates.

You have the last one, so add the other two. The idle alert comes with a follow-up step: when it fires, check why the session went idle.

Two related habits belong with this monitoring. Copy the session events you want to keep into your own logs, and delete sessions that you no longer need.